**Stage 4 of the canva-creator example: HubSpot staging**

Stage 4 of the canva-creator skill's worked example, in Anthropic's small-business plugin, shows Claude creating a HubSpot campaign with a name, a start date and an end date. The sample campaign is "Bloom & Thread — Summer Linen 2026", running from Jun 2, 2026 to Jul 31, 2026. The social posts are then queued, and a table lists each post's scheduled time, channel and caption preview along with the status SCHEDULED.